**Q: I'm testing a Claude Code mod that hooks `turn.step`. Can the fake model reply be a plain function that returns an object, like my other stubs?**

A: No, this one has a different form. In tests run with `claude plugin test`, a stub answers in Claude Code's place, and the stub for `turn.step` is an async generator. Each `yield` is one piece of the model's streamed reply, and the return value is the result of the whole request:

```typescript
on('turn.step', async function* ($, e) {
  yield { kind: 'text', index: 0, text: 'ok' }
  return { turnId: e.turnId, index: e.index, answer: 'ok', toolUses: [], stopReason: 'end_turn', usage: null }
})
```

No model runs in the test. After firing `$.turn.step`, the test reads the stream to its end to get the result.